# A Letter to a New Teammate About Our Memory-Backed Agent

Welcome aboard. Before you read our logs, here is why every session of our `claude-opus-5-6` agent opens the same way.

We list the memory tool, `{"type": "memory_20250818", "name": "memory"}`, in `tools` on the Claude API. It lets Claude keep files under `/memories` between conversations. You will search our prompt for an order to check those files first and find none. The API supplies that order by adding text to the system prompt whenever the tool is present. The text starts with "IMPORTANT: ALWAYS VIEW YOUR MEMORY DIRECTORY BEFORE DOING ANYTHING ELSE.", and step 1 of its protocol has Claude use the `view` command of the `memory` tool to check for earlier progress.

That added text also asks Claude to record status, progress and thoughts while working, which accounts for the writes you see in the middle of a task. Its last line gives the reason: "ASSUME INTERRUPTION: Your context window might be reset at any moment, so you risk losing any progress that is not recorded in your memory directory."

When Claude views a path we don't have, we return the recommended string `The path {path} does not exist. Please provide a valid path.` Please don't "fix" its missing prefix. The missing-path strings for `str_replace`, `insert`, `delete` and `rename` begin with `Error:`, and the one for `view` doesn't. Viewing `/memories` on an empty store is different, since that is not an error.

One last point matters most. Claude never touches our storage. It asks, and our application carries out each operation, so safeguards such as validating every path against directory traversal are our job.